**Briefing: state of Jamf's Claude program at the time of Anthropic's case study**

**Subject.** Jamf manages and secures Apple devices. It gives employees Claude Enterprise for broad knowledge work and uses Claude on Amazon Bedrock, AWS's platform for building generative AI applications and agents, for developer-controlled API access.

**Licensing.** More employees wanted access than Jamf had seats for. The initial 1,000 Claude Enterprise licenses were all assigned within four weeks, and a waitlist exceeding 200 employees formed in days. Jamf was expanding to 2,000 licenses. It had already passed its 2026 goal of 60% active usage across the organization.

**Oversight.** A department scorecard that the AI program team built with Claude informed several decisions. It helped redistribute licenses to employees who needed them. It identified one department whose access was low even though its training completion was strong. It also surfaced a training gap, which led to a gamification initiative.

**Work in progress.** API-based implementations through Claude on Amazon Bedrock were underway for use cases that call for deeper embedding. Jamf's library of 285 documented use cases acted as the pipeline for picking out the workflows that merit such integration.

**Stated aim.** Melissa Dunham, Senior Director of Information Technology, framed the goal this way: "It's a completely different mindset we're trying to cultivate. It's not just 'go use a new tool.' It's thinking differently about how you work, and what your time is actually for." Jamf planned to end the year by putting one question to every team: what did you free up, and what did you do with it?